During a design review for a fishing forecast app, a product manager notices that the Claude integration paces its calls. He wonders whether the team's account has been singled out, and he asks why a paying customer faces any ceiling at all.

The developer's answer is short. The Claude API enforces rate limits and spend limits for two purposes: to prevent misuse and to manage capacity. Rate limits cap requests per minute (RPM) and tokens per minute (TPM), while spend limits cap the monthly cost of API usage. Every usage tier has both kinds, and organizations are placed on a tier automatically, so having limits is the normal case.

The pacing code should stay. If the forecast app outgrows its current numbers, the team can request higher limits, and its organization can move to a higher tier over time.